Some experiments on a warehouse inventory agent built with Claude altered its instructions, while others altered its tool definitions. The developer has been encoding this in a spreadsheet and would rather keep it with each test run.

The claude-api skill's eval report builder accepts an optional `summary.json` in a variant directory, the folder for one tested version such as `v2`. Its shape is:

```text
{"description", "label", "target": "system_prompt"|"skill"|"tools"|"code", "suspicious"}
```

The `target` field takes one of four values: `system_prompt`, `skill`, `tools` or `code`. An instruction rewrite would use `system_prompt`, and a reworked tool definition would use `tools`.

Skipping the file is allowed. When `summary.json` is missing, the report falls back to the first line of `change.md`, the note that explains what changed in that variant and why.